**Q: I tried Claude Managed Agents from PHP in April 2026 and didn't find self-hosted sandboxes or deployments. Did the SDK ever add them?**

Both were added in the following two months. The Anthropic PHP SDK first supported Claude Managed Agents in 0.12.0 (2026-04-08), and features arrived in stages:

- 0.17.0 (2026-04-23): Memory, as a public beta
- 0.20.0 (2026-05-06): multiagents, outcomes, webhooks and vault validation
- 0.23.0 (2026-05-19): self-hosted sandboxes, with sandbox helpers
- 0.29.0 (2026-06-09): deployments and environment variable credentials

An April install would have been 0.17.0 at the newest. Self-hosted sandboxes call for 0.23.0 or later, and deployments call for 0.29.0 or later.